A warehouse dispatch agent requires Claude to call some tool on each step. After the developer made route optimization jobs run in the background, a forced step came back as a call to `wait`, and the dispatcher had no handler for it.

That outcome is allowed. With async tools on the Claude Messages API, the app answers a slow call with `status: "running"` and declares a wait tool in `tools`, which Claude calls to pause until a result arrives. Forced tool use remains supported wherever the model and the thinking setting permit it, and the wait tool is counted among the request's tools.

A `tool_choice` of `any` can therefore select the wait tool, so the dispatcher needs to answer that call. A `tool_choice` of `tool` can also name the wait tool directly. The application does the waiting and answers the call itself.